# Questions on SBC and the NOL Tax Asset in the 3-statement-model Skill

These answers follow `references/formulas.md`, the formula reference of the 3-statement-model skill in the model-builder agent plugin of Anthropic's anthropics/financial-services repository. SBC is stock-based compensation, NOL is net operating loss, and DTA is the deferred tax asset.

**Where does SBC first appear?**
It is an income statement expense. Net Revenue less Cost of Revenue gives Gross Profit, and S&M, G&A, R&D, D&A and SBC are deducted to reach EBIT. SBC is shown as a percentage of Net Revenue, as are Cost of Revenue, S&M, G&A and R&D.

**How does the cash flow statement treat it?**
SBC, linked from the income statement or assumptions, is added in cash from operations (CFO). The full build is Net Income + D&A + SBC - ΔDTA - ΔAR - ΔInventory + ΔAP, with the last three changes coming from the working capital schedule and D&A from its own schedule.

**Does SBC affect retained earnings (RE)?**
Yes, it is added in the roll-forward check:

```
RE Roll-Forward:        = Prior RE + NI + SBC - Div - BS RE  (must = 0)
```

**Where does the NOL reach the income statement?**
EBIT less Interest Expense is EBT, or pre-tax income. NOL Utilization from the NOL schedule is subtracted to give Taxable Income, and Taxes (Taxable Income × Tax Rate) come off before Net Income.

**Where is the DTA held?**
It is a non-current asset fed by the NOL schedule, listed beside net PP&E from the D&A schedule. Current assets are Cash, from cash flow ending cash, plus Accounts Receivable and Inventory, from working capital.

**What happens when the DTA rises?**
The increase counts as a use of cash in CFO. The DTA Tie-Out, NOL schedule DTA minus balance sheet DTA, must equal 0.